**I've always used the Vertex client for Claude on Google Cloud. Is that also the right one for the Anthropic managed offering?**

It isn't. Clients with `Vertex` in the name belong to Claude Models on Google Cloud (Google managed). For Claude Models on Google Cloud (Anthropic managed), you still use the Anthropic SDK for your language, but the client is `AnthropicGoogleCloud`. These languages spell it their own way:

- C#: `AnthropicGoogleCloudClient`
- Go: `googlecloud.NewClient()`
- Java: `GoogleCloudBackend`
- PHP: `Anthropic\GoogleCloud\Client`
- Ruby: `Anthropic::GoogleCloudClient`

Whatever the SDK, the name includes `GoogleCloud`, which Go writes entirely in lowercase. Searching your code for that string is a quick way to find clients for the Anthropic managed offering.